Arjun works in the terminal with the Claude Code CLI every day. Hearing that his company is leaving Claude Enterprise for its own cloud provider, he starts zipping up his configuration and past sessions so he can feed them into whatever import tool arrives.

He can stop. In a move to Claude Desktop on 3P (Claude Desktop on a third-party inference provider), each developer's own Claude Code CLI settings, memory, and local sessions need no import. They already live on the computer, and the right action is to leave them in place.

This covers only what belongs to the developer. Organization-managed settings and skills synced from claude.ai work differently, so Arjun shouldn't assume they behave like his local files. He notes which skills he gets through claude.ai sync and raises them with the admin planning the move for Claude Code CLI users.